An operations lead at a brokerage is writing an internal inventory of everything colleagues might add to Claude. For a financial news plugin under consideration, he must record exactly which functions it offers and how many there are.

The MT Newswires listing in the Claude marketplace gives him the list. Under the heading "Tools," it shows seven entries:

- `fetch_news_by_security`
- `fetch_news_batch`
- `search_news`
- `search_news_by_metacode`
- `list_metacodes`
- `format_news`
- `onboarding`

Going by the names alone, two begin with "fetch" and two begin with "search," and two mention metacodes: `search_news_by_metacode` and `list_metacodes`. The remaining two are `format_news` and `onboarding`. The operations lead can copy these seven identifiers into his inventory as written, alongside the plugin's name, MT Newswires, which describes itself as a real-time global financial news provider.